**Some of our responses come back with `inference_geo: "us"`. I assumed the Claude Agent SDK only knows list prices, so I've been adding the data residency markup to its cost estimate by hand. Is that still needed?**

Not on recent versions. Data residency pricing is a billing rule that the Claude Agent SDK does model, provided you run TypeScript Agent SDK v0.3.239 or later, or Python Agent SDK v0.2.144 or later.

On those versions, whenever the `usage` of a response reports `inference_geo: "us"`, the SDK takes the list price of that response's tokens and multiplies it by 1.1. The multiplier covers tokens only. Fees charged per request, web search for example, are left as they are. The resulting `total_cost_usd` remains a client-side estimate and is not authoritative billing data.